**Null installation preferences on a Claude Enterprise plugin**

When a plugin returned by the Claude Enterprise Plugins API has no organization-wide installation value and no inheritance flag, it belongs to a member. Only organization-owned plugins report the organization-wide setting (in `organization_installation_preference`) and whether it is taken from the marketplace's default (in `organization_installation_preference_inherited`). The object that states who holds the plugin reads like this for a member's personal marketplace:

```json
{"type": "user", "user_id": "user_..."}
```

For a plugin that the organization holds, it reads `{"type": "organization"}` instead. That object is the plugin's `owner` field.